**We run the Claude Code gateway with `forward_user_identity` upstreams. My understanding is that a 429 from one of them makes the gateway fail over to the next upstream. Still true?**

Not since Claude Code 2.1.267, for a developer whose email was forwarded. That release changed `forward_user_identity` upstreams so that the 429 is returned as-is to that developer, and the gateway no longer fails over to the next upstream in this case. Failing over was the earlier behavior, which matches what you remember.

The reason for the change is the proxy's per-user limits: handing the 429 back to the developer makes those limits hold. Note the condition, as the change covers developers whose email was forwarded to the upstream.